A developer inherits an older customer-onboarding app whose video area stays blank. The existing code tries to draw each participant onto a canvas, and he wonders whether that approach is still right.

For the Zoom Video SDK for Web, the Zoom plugin's video-sdk/web skill answers "video not showing" with a direct instruction: use `attachVideo()`, not `renderVideo()`, which is deprecated. Calling `attachVideo()` with a user ID and a quality setting returns a video element. His code must then append that element to a container in the DOM.

```javascript
import { VideoQuality } from '@zoom/videosdk';

const videoElement = await stream.attachVideo(userId, VideoQuality.Video_360P);
document.getElementById('video-container').appendChild(videoElement);
```

Here `stream` is the result of `client.getMediaStream()`, which has to be called after `client.join()` completes.